**Three turns into a conversation, I noticed a chunk in the history that looks like a tool call, though my handler never fired. Model is Claude Opus 5, thinking disabled.**

That is a known output problem of Claude Opus 5 when thinking is off: it can write a tool call into its text rather than make a real call. Text of that kind never runs, which explains the silent handler. It also stays in the history, so later turns carry it along.

The fix is to turn adaptive thinking on and choose a lower effort level in `output_config.effort`, for example:

```json
"thinking": {"type": "adaptive"},
"output_config": {"effort": "low"}
```

If thinking has to stay off, remove any prompt instruction that tells Claude Opus 5 not to think.